A developer adding Claude-written product descriptions to a Ruby storefront wants to authenticate with AWS credentials. They type `Anthropic::AwsClient.new` and get a `NameError`.

The cause is capitalization. The Ruby client for Claude Platform on AWS (Anthropic-operated access to Claude through AWS infrastructure) is `Anthropic::AWSClient`, with `AWS` in capitals. The spelling `AwsClient` raises a `NameError`. Two gems are installed:

```bash
gem install anthropic aws-sdk-core
```

The client needs an AWS region and a workspace ID, which routes requests to the shop's Claude workspace. The storefront can pass both as keyword arguments:

```ruby
client = Anthropic::AWSClient.new(aws_region: "...", workspace_id: "...")
```

Alternatively, with `AWS_REGION` and `ANTHROPIC_AWS_WORKSPACE_ID` set in the environment, no arguments are needed:

```ruby
client = Anthropic::AWSClient.new
```

Neither value has a default fallback, so one of these two routes has to supply each of them.